Claude Cowork uses SAML or OIDC for sign-in and SCIM for provisioning, and on Enterprise plans custom roles let admins scope capability by group. These features enforce a requirement that Anthropic Deputy CISO Jason Clinton sets for any agent environment in his CISO's guide to agentic AI: identity comes from the organization's IdP (identity provider). An agent's identity has to be issued and revoked where everything else already is, with existing groups as the unit of policy.